**The commit command in claude-agent-sdk-python: frontmatter and context**

The GitHub repository anthropics/claude-agent-sdk-python holds the Python SDK for Claude Agent. Alongside the SDK code, it includes a Claude Code custom slash command, which is a Markdown file of instructions for Claude. The file is `.claude/commands/commit.md`, and it opens with frontmatter, the block of settings between two `---` lines at the top:

```
---
allowed-tools: Bash(git add:*), Bash(git status:*), Bash(git commit:*)
description: Create a git commit
---
```

Two keys appear in that block. The `description` key states the purpose in four words, "Create a git commit". The `allowed-tools` key limits the tools of the command, and it has three entries, each a Bash pattern for one git subcommand: git add, git status and git commit. No other command is on the list.

After the frontmatter comes a part headed Context, which pulls the state of the repository into the command. Each line pairs a label with a shell command written in the !`command` syntax, an exclamation mark followed by the command in backticks:

```
## Context

- Current git status: !`git status`
- Current git diff (staged and unstaged changes): !`git diff HEAD`
- Current branch: !`git branch --show-current`
- Recent commits: !`git log --oneline -10`
```

These four lines cover the status of the repository, the diff of both staged and unstaged changes, the name of the current branch and the recent commits. Of the four commands, only `git status` also has an entry in `allowed-tools`. The other three, `git diff HEAD`, `git branch --show-current` and `git log --oneline -10`, appear only under Context.